**How altered skill content can still pass the hash check**

A gateway or any other intermediary between an MCP host and a server can replace a skill file and, in the same step, replace the hash that the listing publishes for it. The host's comparison would succeed, since the hashes carry no signature and come from the same server as the files. Passing the check establishes that listing and content are consistent, and leaves the trustworthiness of both open. For this reason SEP-2640, the Model Context Protocol Skills Extension proposal (created 2026-04-23, Final), forbids hosts from relying on a digest match as a security boundary.